An aggressive risk posture paired with a $25K materiality threshold is one example of a corporate practice profile at odds with itself. Another is listing "SEC counsel" for escalation while the Public Company module is off. When an edit would produce a conflict of this kind in Anthropic's corporate-legal plugin (repository anthropics/claude-for-legal), Claude is instructed to point it out to the user. Both examples and the instruction appear in the guardrails of `/corporate-legal:customize`.